Removing the status line from an agent's interface changes what users see, but the notes behind it stay on the bill. When Claude Fable 5.2 or another supported model writes a note before a tool call, the whole note counts as output tokens, displayed or not. Even an app that shows the note receives only a summarized version in the thinking block, so the visible text understates the billed length. These rules apply to progress updates, whose display setting is a Messages API beta.